To find out whether a new offline installer version of Claude Desktop on third-party (3P) is out, send a `GET` request to your platform's fixed download URL and don't follow the redirect. Scripts should swap the host `claude.ai` for `api.anthropic.com` to avoid a possible HTTP 403. The redirect points at the most recent version that has finished its rollout, and that version's number can be read from the response's `Location` header.